**Comparison: Claude Fable 5 and Earlier Claude Models on Long Tasks**

Anthropic's July 16, 2026 article "Working with Claude Fable 5 in Claude Cowork" contrasts the model with its predecessors on two points.

| Point | Earlier models | Claude Fable 5 |
|---|---|---|
| Holding on to context, preferences and skills | Previous models may have lost track over long stretches and needed reminding. | Claude Fable 5 applies them across entire tasks, even tasks that take days. |
| Effort setting in Anthropic's testing | Earlier models ran at their highest effort levels. | Claude Fable 5 at lower effort often matched or exceeded their performance. |

**What stays the same.** Anthropic's established practices still matter: prompting best practices, providing context, and building skills. Skills capture repeatable processes such as weekly team updates, sales call prep or customer feedback analysis. Anthropic says Claude Fable 5 performs even better with these practices in place.

**What changes for the user.** Anthropic says getting the most from the model requires a change in how one works with it. The comparison it draws is to a highly capable colleague: the user lays out the situation, both sides agree on what a strong final result looks like, and the colleague is left to work. Time moves away from checking each step and toward deciding what the work should be.

**The kind of work involved.** By Anthropic's account, Claude Fable 5 is especially effective at multi-step workflows that it carries out alone for extended periods while testing and evaluating its own results. Redlining multiple contracts in a folder is one example. Others are performing due diligence ahead of generating board presentations and conducting deep research that it incorporates in a first-draft memo.